**What Slack replies depend on in a self-hosted environment**

For Claude to post its reply in Slack from a Claude Tag session, a hook supplied by Anthropic's control plane has to run inside your runner container. That hook and the others delivered to Claude Tag sessions call an interpreter that your image must provide. When slimming down or customizing a Claude Code self-hosted runner image that serves these sessions, leave `python3` installed and reachable on `PATH`. Self-hosted environments, which run cloud sessions within your network, are in public beta on Team and Enterprise plans.